**Viewing an MCP Inspector catalog offline, and what stays unredacted**

Checking which servers an MCP Inspector catalog contains requires no connection to them. Before sharing that output in an issue, handle the raw URL and `detail` fields as sensitive: credentials placed in a server `url` as userinfo or query tokens, or in stdio `args`, are left unscrubbed. Redaction covers secret-bearing fields such as OAuth client secrets, sensitive headers and `env` values. That behavior belongs to the CLI method `servers/show`, which displays a single entry, while `servers/list` enumerates the catalog:

```bash
mcp-inspector --cli --catalog ~/.mcp-inspector/mcp.json --method servers/list
mcp-inspector --cli --catalog ~/.mcp-inspector/mcp.json --method servers/show --server my-server
```